A podcast-transcript search product is sold to customers on several clouds. Its engineers want refused requests retried on a second model with credit for cached input, and they ask where that works and who may send the retry.

The feature is fallback credit: a refusal can include a token that the retry redeems. It is in beta (header `fallback-credit-2026-07-01`) on the Claude API, Amazon Bedrock including bedrock-runtime, Claude Platform on AWS, Claude Models on Google Cloud in both the Anthropic managed and Google managed forms, and Microsoft Foundry.

Two of these platforms have no workspaces: Amazon Bedrock and Claude Models on Google Cloud (Google managed). There the token is bound to the caller identity, so the engineers send the retry with the same credentials as the refused request. A token also has to be redeemed on the platform that issued it.